# Questions and answers: message threads in an agent's tool loop

**Why would a tool-calling agent use a message thread?**
An agent built on the Claude Messages API may run many turns, and in stateless form every turn makes the API receive, validate and tokenize the growing history again. A message thread (beta) keeps the history on the server briefly. Requests stay small, and time to first token holds lower and steadier while the loop lengthens.

**Is this the thread that Managed Agents sessions have?**
No. A session thread belongs to a Managed Agents session and has separate endpoints. A message thread is found only on the Messages API, and it can't be listed, read or deleted through any API.

**Claude returned a `tool_use` block. What goes in the next request?**
Send a `user` message holding the `tool_result` blocks that answer it, with `"thread": {"type": "continue", "previous_message_id": "<previous response id>"}`. Stateless code would first append the response containing the `tool_use`. In a thread that message is already stored, and starting the request with it causes an error.

**What can break the chain in the middle of a loop?**
The API may not have stored the last turn, for example when `max_tokens` truncated a tool call at the end of it or when a fallback model produced it. New content can also be incompatible with what is stored, as with the first image in a conversation that was image-free until then. Plain expiry is another cause.

**How does the agent recognize the break?**
The continue request fails with a 404 whose `error.details.error_code` is `"thread_not_found"`, with no explanation of which cause applied. The handler should test that code and not the status alone, since a request naming an unknown model also returns 404.